**"Azure AI Foundry" means Microsoft Foundry in this message**

"Azure AI Foundry" is another name for Microsoft Foundry, and it's the one used in this 400 `invalid_request_error`:

```text
The `fallbacks` parameter is not supported for Azure AI Foundry requests.
```

The message says that server-side fallback, the Claude beta feature that retries a refused request on another model through the `fallbacks` parameter, isn't available on Microsoft Foundry. Two options remain on that platform: client-side fallback, or a retry that you write yourself.